**Picking a threshold the eval can resolve**

Imagine an eval of a Claude app whose score moves by about 2 points between identical runs. Declaring that any gain over half a point counts as progress asks the eval for a distinction it cannot make, and a stopping rule built on that number never fires honestly. The threshold needs to exceed the measured noise floor, so here it belongs above 2 points. In the `/claude-api hillclimb` workflow this threshold is delta, used by the "until plateau" rule to decide which rounds count as flat.